**The `${VAR:?}` form in the MCP tunnel Compose file**

`${VAR:?}` is the pattern that the reference `docker-compose.yaml` for a Claude Enterprise MCP tunnel uses whenever it pulls a value from the `.env` file. All three services, `setup`, `mcp-proxy` and `tunnel-client`, write their variables this way. The four names that take the form are `PROXY_IMAGE`, `TUNNEL_CLIENT_IMAGE`, `TUNNEL_ID` and `TUNNEL_DOMAIN`. This excerpt from the `setup` service shows three of them:

```yaml
  setup:
    image: ${PROXY_IMAGE:?}
    command:
      - --tunnel-id=${TUNNEL_ID:?}
      - --tunnel-domain=${TUNNEL_DOMAIN:?}
```